**Text pulled in through a Claude connector: does it keep its sensitivity label?**

No. Some content that reaches Claude only as text has no Microsoft Purview sensitivity labels in the places where the Compliance API reports them (file metadata, chat messages, and the Activity Feed's upload activities). Text from Claude connectors is one example. Two others tend to surprise people, because Word and PowerPoint are otherwise among the file types whose labels Anthropic reads:

* Word and PowerPoint files in a project on claude.ai
* Word and PowerPoint files in a chat where code execution is off

Those three cases are examples, so other text-only content can lack labels too. Label reporting is in beta for Claude Enterprise organizations.